A company that wants to extend Enterprise Frontier Safeguards (beta) to its own customers needs Anthropic's approval to offer EFS to them. Without that, the program serves the organization's internal work only. Applying through a software vendor's link for Claude requests doesn't widen the scope, because approval by that route reaches only what the company does internally. During the application, the company is asked to confirm this internal-use limit.